**Q: Before I wire anything into my app, I'd love to just watch ClaudeForFoundationModels produce an answer in my terminal. Is there a demo?**

Yes. The repository of this beta Swift package includes `Examples/ClaudeExample`, a runnable command-line target. It streams one chat turn through Apple's `LanguageModelSession` to the terminal and prints token usage at the end. Running it requires a macOS 27 host.

```sh
ANTHROPIC_API_KEY=<key> swift run ClaudeExample "What should I see in Kyoto?"
```

To enable server-side web search for that turn, pass `--search`:

```sh
ANTHROPIC_API_KEY=<key> swift run ClaudeExample --search "Top spaceflight news this week?"
```